**Before I copy commands to fix a wrong domain or ID on a Claude Enterprise MCP tunnel, what defaults are baked into them?**

Unless a particular step says otherwise, Helm commands expect a `values.yaml` file and the name `mcp-tunnel`, and Docker Compose commands expect you to be in the install's deployment directory.

If your install has a different name, substitute it for `mcp-tunnel` in every step and command, including those in related procedures you're sent to. An install named `ops-tunnel`, for example, would use `kubectl -n ops-tunnel` where a command shows `kubectl -n mcp-tunnel`.

Installs made with Argo CD or `kubectl apply`, Kustomize included, follow the Helm instructions wherever their own tool has none.